**Task Board example in the email agent demo**

The Task Board is a complete, working example of the UI State and Components System in the email agent demo of the anthropics/claude-agent-sdk-demos repository. That system keeps persistent data separate from the React code that displays it, and the TypeScript Task Board shows each piece. Its state template is `agent/custom_scripts/ui-states/task-board.ts`, and its React component is `client/components/custom/TaskBoard.tsx`. Two actions change the data: `create-task.ts` creates new tasks, and `update-task-status.ts` moves tasks between columns.